Grace is debugging a sandboxed Python script on Windows. It requests a `localhost` URL, and she is surprised to see the request handled by the sandbox's network filter as though it were a website on the internet.

That is how Anthropic Sandbox Runtime (srt) behaves on Windows (alpha) while loopback is closed, which is the default with `network.allowLocalBinding` off. In that mode the sandbox sets no `no_proxy` variable, the environment variable that tells clients which hosts to contact without a proxy. HTTP clients therefore send `localhost` requests to the sandbox's proxy like any other request. At the proxy, the domain allowlist, srt's list of permitted hosts, decides whether they go through.

With loopback open the sandbox does set `no_proxy`, and proxy-aware clients then connect to local servers directly.